**What a 404 means when fetching a Claude API review notice**

*Q: My code treats a 404 from the review notice endpoint as proof that the ID is bogus and drops it. Safe assumption?*

No. On Get Review Notice (`GET /v1/compliance/review/notices/{notice_id}`, in the beta Compliance review part of the Claude API), two situations produce the same 404: the notice doesn't exist, or it exists and your API key can't list it. Nothing in the 404 lets you distinguish them, so it shouldn't be read as confirmation that an `rvn_...` ID is invalid. Check both the ID and the key you're sending before discarding anything. An Admin API key with the `read:compliance_review_cases` scope can call this endpoint, which reads a single message from Anthropic to an organization.